A general counsel, Elena, hears that her team wants to add skills written by outside authors. She asks what such a skill could reach once it is installed, and what stands in its way.

The README of the Legal Builder Hub plugin, in Anthropic's `claude-for-legal` repository, says that installed community skills run with the user's access to client data, matter files and the team's playbook. For that reason the hub treats every install and every update as a trust decision. It uses four layers of defense:

1. An admin-controlled allowlist of registries, publishers and MCP connectors.
2. Display of the raw `SKILL.md` file instead of a summary.
3. Heuristic scans for prompt-injection patterns.
4. Human approval, every time.

None of the four is sufficient on its own, so Elena should not read a pass at one layer as a reason to skip the others.